**Viewing and changing organization compliance settings in Python**

Reading and changing an organization's compliance settings both go through one path, /v1/organizations/compliance_settings: GET reads them and POST modifies them. Either way the result type is `BetaComplianceSettings`. No ID is passed for the read, so the call has empty parentheses. In the Anthropic Python SDK these beta operations are `client.beta.organization.compliance_settings.retrieve()` for the GET and `client.beta.organization.compliance_settings.update(**params)` for the POST.

```python
client.beta.organization.compliance_settings.update(**params)  # POST
client.beta.organization.compliance_settings.retrieve()        # GET
```